**Q: Even for a repeat late payer, the invoice-chase firm reminder avoids threats and caps, correct?**

Correct. The firm reminder example in the invoice-chase skill of Anthropic's Small Business plugin describes its tone as "Firm but professional — no threats, no caps". The customer in the example is the made-up Smith LLC, scored `repeat-late` after paying late on 3 of its last 4 invoices and now 47 days past due on USD 450. Even with that history, the sample email opens with "Hi Tom," states the invoice facts, asks "Please remit payment by May 2" and offers to sort out any question. It mentions no penalty or consequence for missing the deadline.